# Worked example: a telemetry destination on Google Cloud (Anthropic managed)

A team uses Claude through Google Cloud (Anthropic managed) and runs an OpenTelemetry collector at `https://gateway.example.com`. They want to register it as a telemetry destination, the endpoint to which the organization's spans are delivered.

They start from the request for the direct Claude API, which sends three headers: `Content-Type: application/json`, `anthropic-version: 2026-10-21`, and `Authorization: Bearer $ANTHROPIC_API_KEY`. The first two carry over to Google Cloud untouched, and so does the JSON body. The third changes, because Google Cloud takes a Google access token in place of the Anthropic key. The `gcloud` command prints that token inline. The URL changes as well: it points at `claude.googleapis.com`, names the project, and uses the `global` location.

```bash
curl https://claude.googleapis.com/v1/projects/$ANTHROPIC_GOOGLE_CLOUD_PROJECT/locations/global/claudeOrganization/invoke/v1/organizations/telemetry_destinations \
    -H 'Content-Type: application/json' \
    -H 'anthropic-version: 2026-10-21' \
    -H "Authorization: Bearer $(gcloud auth application-default print-access-token)" \
    -d '{
          "endpoint_url": "https://gateway.example.com",
          "workspaces": {
            "type": "all"
          }
        }'
```

The `anthropic-workspace-id` header belongs to the Claude Platform on AWS form of this call, so the team leaves it out.

In the returned destination they read the `traces` object, which has four fields. `content_mode` states what the spans contain, for example `"metadata_only"`. `enabled` shows whether the destination receives traces. `endpoint_url` is `null` when no separate traces URL is registered, in which case traces go to the base URL with `/v1/traces` appended. `max_content_bytes` limits content per span, and it applies once `content_mode` is `content`.